The marketing team runs its tone-of-voice skill all day in claude.ai chat, yet the operations analyst's report shows a blank where its list-price value should be. The engineers' skills have numbers in the same column.

The column is `attributed_list_price` from the Claude API's beta Get Skill Usage endpoint, which requires a Claude Enterprise plan and an API key with the `read:analytics` scope. It comes only from request-level attribution in Claude Code, Cowork and Office Agent. Usage in claude.ai chat carries no request-level attribution and contributes nothing.

```
GET /v1/organizations/analytics/skills?date=2026-07-08&group_by[]=product
```

In this breakdown, the field is null on `chat` product rows. On ungrouped rows, it covers only the Claude Code, Cowork and Office Agent share, and it is null when no attributable usage exists. The analyst should not read a chat-heavy skill's low or missing value as low use.